**Appending the partial response fails on some fallback credit retries. Which ones?**

*Our Claude API code always appends the refusal's assistant content when redeeming a token. Some retries return an error starting `fallback_credit_token: the appended-assistant retry form is not available`.*

Two request settings exclude that retry form in the fallback credit beta (`fallback-credit-2026-07-01`). One is `output_config.format`, which the message calls `output_format`. The other is a forced `tool_choice`, meaning `any` or `tool`. For either setting, leave off the appended assistant message and resend the original request body to redeem the token.

A special case remains: if server tools also ran on such a request, neither retry form is accepted and the token should be discarded.